`dashboard-builder` is a guide for building Better Stack dashboards and one of the skills included in the Better Stack plugin for Claude. Its description names two triggers for loading it. One is a request to create a dashboard, and the other is a request to add multiple charts in Better Stack.